**Q: Going by the name, I take it the building-a-full-application skill in the Pigment plugin for Claude only applies when you start from nothing. Correct?**

That is only one of its two uses. The building-a-full-application skill, included in the Pigment plugin in the Claude marketplace, is used when building a complete Pigment application from scratch, as you guessed. Its description adds a second condition: it is also used when a request spans multiple modeling phases. Either condition is enough for the skill to apply. The listing classes building-a-full-application as a planning skill, the same label it gives architecting-multi-application-solutions, whereas skills such as aggregating-view-data and auditing-a-pigment-application are labeled execution skills.